Ten companies that use Claude through one platform share a risk if their requests reach the Claude API under a single organization with nothing else in place. Should one company's traffic trip Anthropic's automated safety classifiers, the resulting enforcement action can apply to the whole organization. Giving each of the ten its own user profile, and sending that profile's ID on the company's requests, changes what enforcement can target: a restriction or ban can land on the one profile, and when it lands there the other nine companies' requests are not affected.